**A reply that was cut short**

A sales-report generator runs slow database exports through Claude. One reply hits the output limit partway through, and the developer must decide whether the fragment belongs in the saved conversation.

An async tool loop on the Claude Messages API, which runs slow tools in the background on supporting models, continues for only two values of `stop_reason`: `tool_use` and `end_turn`. Any other value, such as `max_tokens`, ends the loop, and that response is left out of `messages`. In Python, the check comes before anything is stored:

```python
response = client.messages.create(
    model="claude-opus-5-6",
    max_tokens=1024,
    tools=tools,
    messages=messages,
)
if response.stop_reason not in ("tool_use", "end_turn"):
    print(f"Claude stopped early: {response.stop_reason}")
    return
```

If the message printed is `Claude stopped early: max_tokens`, raise `max_tokens`. Exports that are still running get stopped in cleanup and receive a `failed` result in `messages`.